Claude Managed Agents agent configurations, the reusable and versioned definitions that hold an agent's model, system prompt, tools, MCP servers and skills, are offered on four platforms: the Claude API, Amazon Bedrock, Claude Platform on AWS, and Claude Models on Google Cloud (Anthropic managed). The status on all four is beta, and the Managed Agents API is listed with all models on each. Some of the agent setup behavior works differently on Amazon Bedrock.